**Q: New Managed Agents features from Code w/ Claude London?**

Anthropic announced two new capabilities for Claude Managed Agents at Code w/ Claude London 2026, both on the Claude Platform. The first is self-hosted sandboxes, announced in public beta, which let an agent operate in a sandbox that the customer controls. The second is MCP tunnels, announced as a research preview, which connect agents to the customer's private Model Context Protocol (MCP) servers. The two were at different release stages, and Anthropic's May 26, 2026 recap of the event invited teams to request access to MCP tunnels.